**`tool.accept_decision`**

`tool.accept_decision` is an attribute on the `agent.tool_execution` span in Office agents telemetry. It records how the permission decision for a tool call was made, using one of three values:

- `manual`: the user approved this specific action.
- `auto_accept`: the user had previously granted standing approval.
- `deferred`: the action was queued for later review.

Organizations can use it to audit approval patterns. The attribute arrives at a custom OpenTelemetry collector, which is available to Claude Enterprise organizations and to deployments on Amazon Bedrock, Google Vertex AI or a gateway.